Event deltas are a beta capability of Claude Managed Agents, and that status is the same on every model. The feature lets a client display an agent's response text as a live preview while the model is still generating it. Requests need this beta header:

```
managed-agents-2026-04-01
```

Beta headers give access to experimental features and new model capabilities before they become part of the standard API. The header is separate from the per-connection `event_deltas[]` opt-in, which a stream also needs in order to receive previews.